**We hold a Priority Tier commitment and run Claude Opus 4.8. I've been assuming it will cover our capacity once we're on Claude Opus 5.6. Correct?**

Leave it out of your plan. If you have a commitment, plan your Claude Opus 5.6 capacity without Priority Tier. This step applies to Messages API migrations from Claude Opus 4.8, Opus 4.7, Opus 4.6, Opus 4.5 and Opus 4.1, so your starting model is included. A related step matters if your volume is large: on the Claude API, heavy traffic should move to Claude Opus 5.6 gradually, whichever model it comes from.